Before his team commits a sprint to an AI feature, Kenji, an engineer at a logistics startup, wants the smallest possible test: a few lines that send something to Claude, so he knows his setup is ready. He has an API key from platform.claude.com in `.env.local` and has run `npm install @anthropic-ai/sdk`.

The most basic Claude API call with the Anthropic TypeScript SDK suits this test. It is one `messages.create` call with a model, a token limit and a single user message:

```typescript
import Anthropic from "@anthropic-ai/sdk";

const client = new Anthropic();

const msg = await client.messages.create({
  model: "claude-sonnet-5",
  max_tokens: 2048,
  messages: [{
    role: "user",
    content: "Hello, Claude",
  }],
});
```

The `model` value selects `claude-sonnet-5`, and `max_tokens: 2048` caps the length of the response. The reply arrives in `msg`, where `msg.content` is an array of blocks rather than a string.